After changing the algorithm option in her authentication library to RS256, a developer of a genealogy research app inspects a fresh Claude account login token. Its header still says `alg` is ES256, and she suspects a caching bug.

Nothing is broken. In Sign in with Claude, a Beta Service whose behavior can change, an algorithm setting in a library or service controls only what that library or service accepts. It has no effect on how Anthropic signs the ID token. The single control for signing is the app's **ID token signing algorithm** setting in the Claude Console. To receive RS256 tokens, someone with the Admin role in the Claude Console organization sets it to **RS256** on the app's **Settings** tab and clicks **Save changes**. Otherwise she should set the library back to ES256 to match the tokens she gets.